Decisions made locally at each step can coexist with an overall flow fixed in advance, even if some steps involve dynamic choices like routing or retries. To illustrate this, Anthropic points to a manufacturing assembly line, where every station has a skilled worker deciding how to handle their own tasks. The comparison appears in Anthropic's March 2026 article on workflow patterns, which says agent workflows operate the same way.